**Q: Claude for PowerPoint built several slides at once, and in our OpenTelemetry collector a bunch of tool spans have no approval value. Is data getting lost?**

Nothing is lost. With a Claude account sign-in, Claude for PowerPoint can build several slides at once using the `delegate_slides` tool, which hands the work to slide workers. Each tool call that the add-in runs or refuses for a worker gets its own `agent.tool_execution` span, and its parent is the span of the `delegate_slides` call.

Worker spans carry no `tool.accept_decision`, the attribute that records whether approval was required, because a worker's call never asks for approval. The one decision that covers the workers' edits is recorded on the `delegate_slides` span, so read it there.